**Q: I heard some of the k12-teacher-skills rubric criteria can't be scored properly without access to a Learning Commons dataset. True?**

That's correct. The skills in Anthropic's k12-teacher-skills repository depend on Learning Commons' Knowledge Graph (KG), a curated, structured dataset of academic standards, learning progressions, misconceptions and high-quality instructional materials. Rubric criteria that reference specific KG-sourced content require KG access to score accurately against real model outputs. The evals README gives standard progressions, IM misconceptions and learning components as examples of such content. For getting set up with the Learning Commons MCP, the README points to https://learningcommons.org.